A developer whose Claude Code session is signed in with a Claude Console pay-as-you-go (PAYG) account, but who wants to use an individual Pro, Max, or Ultra subscription instead, can change accounts from within Claude Code with the `/login` command. A new user needs no switch. With an active Pro, Max, or Ultra subscription and Claude Code installed, entering ordinary Claude credentials at the prompt shown during setup or first use ties the plan to Claude Code.